`sources.guest_policy` is a read-only block of the `anthropic_beta_claude_tag_slack_workspace` data source in the Anthropic Terraform provider, which is in public beta. It names the settings level that a connected Slack workspace's `guest_policy` comes from. The `guest_policy` setting controls what Claude does in a channel while a Slack guest is in it. The block has six nested attributes:

```
sources.guest_policy.default
sources.guest_policy.slack_channel
sources.guest_policy.slack_default
sources.guest_policy.slack_grid_channel
sources.guest_policy.slack_parent_channel
sources.guest_policy.slack_workspace
```